During a code review at an insurance company, Mei notices that a colleague's request for taking someone out of a group carries a line with a date in it. Another script in the repository has no such line, and she asks whether one of the two is wrong.

The line is the `anthropic-version` header. On the Claude API's Remove RBAC Group Member endpoint, which removes a User from an RBAC Group and is available to Claude Enterprise organizations only, `anthropic-version` is an optional string header. A request may include it or omit it. Anthropic's example call includes it with the value `2026-10-21`:

```bash
curl https://api.anthropic.com/v1/organizations/rbac_groups/$RBAC_GROUP_ID/members/$USER_ID \
    -X DELETE \
    -H 'anthropic-version: 2026-10-21' \
    -H "Authorization: Bearer $ANTHROPIC_API_KEY"
```

With or without the header, membership of groups with source type `"scim"` cannot be modified via the API.